# How to add prompt support to a Python MCP client

An MCP (Model Context Protocol) client needs two methods before it can use a server's prompts: one that lists every prompt the server makes available, and one that fetches a single prompt with its variables filled in. The steps below follow the Python client built in the Claude Academy course on Claude with Google Cloud's Vertex AI, where `self.session()` returns the client's session with the MCP server.

**Step 1: list the prompts.** Call `list_prompts()` on the session and return the `prompts` field of the result.

```python
async def list_prompts(self) -> list[types.Prompt]:
    result = await self.session().list_prompts()
    return result.prompts
```

The return type is a list of `types.Prompt` objects.

**Step 2: retrieve one prompt.** Pass the prompt's name and a dictionary of arguments to the session's `get_prompt`, then return the `messages` field.

```python
async def get_prompt(self, prompt_name, args: dict[str, str]):
    result = await self.session().get_prompt(prompt_name, args)
    return result.messages
```

Both methods are `async` and both await a session call, but they read different fields: listing returns `result.prompts`, and retrieval returns `result.messages`.

**Step 3: hand the messages to Claude.** What `get_prompt` returns is already a conversation. The messages can be fed directly into Claude, with the argument values already in place.

With these two methods written, the client can discover what the server offers and obtain a complete prompt for whichever entry the user picks.